Users of a slide-making app stare at a blank preview while Claude writes a long outline as the input to the app's own tool, and then the whole outline appears at once. The front-end developer would like it to fill in as it is written.

On a custom tool in the Claude beta Messages API, `eager_input_streaming` controls this. With `true`, tool input parameters are streamed incrementally as they are generated, and types are inferred on the fly instead of buffering the full JSON output.

```json
{
  "name": "render_outline",
  "input_schema": {"type": "object"},
  "eager_input_streaming": true
}
```

The other two settings differ from each other. `false` disables streaming for that tool even if the fine-grained-tool-streaming beta is active. Null, the default, uses the default behavior based on beta headers. The setting is per tool, so his other tools can keep their own values.